Sofia is adding a collapsible "how Claude got here" box to a museum's exhibit-planning tool. She wants it folded by default when the explanation is long, so she needs to know how much text came back.

With extended thinking on Claude Sonnet 5.5, a Messages API request that sets `thinking={"type": "adaptive", "display": "summarized"}` can return thinking blocks holding a summary of the reasoning. In the Anthropic Python SDK, she measures them as the Claude Cookbook does:

```python
# response from client.messages.create(...)
summary_chars = sum(
    len(block.thinking) for block in response.content if block.type == "thinking"
)
```

The result is a number of characters, not tokens, which suits a layout decision. It is 0 when Claude Sonnet 5.5 decides no thinking is needed and returns no thinking block. For usage figures she reads `response.usage.output_tokens` instead, which counts the full thinking plus the final answer.